**Getting a fair before-and-after on the Claude API**

Because Claude API latency moves with traffic load and time of day, comparing today's timing of a change against last week's baseline can mislead. A fair test has several conditions: identical tasks for both versions, the old and new setups interleaved, a warm cache, and a client whose view matches production's. Together these amount to running the current setup and the changed one within the same run.